**`CLAUDE_CODE_USE_ANTHROPIC_AWS`**

`CLAUDE_CODE_USE_ANTHROPIC_AWS` routes Claude Code through Claude Platform on AWS, the Anthropic-operated Claude API with AWS authentication. When it is unset, or holds a value that doesn't parse as truthy, that likely explains requests still going to `api.anthropic.com`. Set it to `1`, then run `/status` to confirm the resolved provider. Two other variables outrank it: `CLAUDE_CODE_USE_BEDROCK` and `CLAUDE_CODE_USE_FOUNDRY` take precedence if either is also set.

```bash
export CLAUDE_CODE_USE_ANTHROPIC_AWS=1
```